More than $18 billion in verified technology transactions, written as "$18B+", is the pool of data that one Claude marketplace listing offers as a yardstick for what buyers pay for software and AI. Benchmarking here means comparing a user's own pricing with those transactions. The claim comes from Tropic, whose listing presents the comparison as the result of connecting Tropic to Claude.